**The chart plan for pages 18–34 of an initiation report**

The initiating-coverage skill, part of the equity-research plugin in Anthropic's anthropics/financial-services GitHub repository, includes a file called report-template.md. It assigns charts to each stretch of an equity research initiation report, usually naming the chart type as well.

Growth Outlook (pages 18-20) receives four charts: a revenue bridge showing drivers as a waterfall, market share evolution as a line chart, a product roadmap as a timeline, and geographic expansion as a map with a timeline.

Financials (pages 21-24) is marked as a critical section. Two of its charts are flagged as must-haves: revenue by product or segment (stacked area) and revenue by geography (stacked bar). The rest are an annotated line of the revenue growth trajectory, a gross margin line, operating margin progression as a waterfall or line, free cash flow as a bar and line combo, a multi-panel dashboard of key operating metrics, and a grouped bar comparing Bear, Base and Bull scenarios.

Industry Overview (pages 25-30) lists six charts: market size evolution as an area chart with the compound annual growth rate (CAGR), a 2×2 competitive landscape map, a market share pie, market share over time as a line, segmentation of the total addressable market (TAM), and industry trend charts.

Valuation (pages 31-34) closes the plan. It calls for a heat map of discounted cash flow (DCF) sensitivity, a DCF waterfall from the present value of cash flows to equity value, a scatter plot of trading comparables ("comps") showing growth vs. multiple, grouped bars of peer valuation multiples, a football field chart of valuation ranges, and price target scenarios as bars with upside and downside.